**Q: I was planning to let everyone join my Zoom Video SDK session and then promote someone with `makeHost()` or `makeManager()`. That's how host and co-host get assigned, isn't it?**

That step isn't needed. The Video SDK authorization reference in the partner-built Zoom plugin for Claude says host and co-host status is determined entirely by `role_type` in the JWT (JSON Web Token) that a user joins with, not by runtime API calls. It advises using the JWT role instead of `makeHost()` or `makeManager()`. In practice you choose the role when your server generates the token: `role_type` 1 for someone who should be host or co-host, and `role_type` 0 for a participant.